`write_to_file` saves downloaded content to a local path in the Anthropic Python SDK, completing the retrieval of a Claude Managed Agents (beta) output file. It is called on the object returned by `client.files.download`, which takes a file ID from the session's Files API listing. The `if files.data:` check skips the download when the list is empty.

```python
files = client.beta.files.list(scope_id=session.id, betas=["managed-agents-2026-04-01"])

if files.data:
    content = client.files.download(files.data[0].id)
    content.write_to_file("/tmp/output.txt")
```